The Versine plugin for Claude is built for everyday money between a user and people that user already knows. Its marketplace listing gives three examples of what it is for. One is settling up after a dinner, another is asking a friend to pay the user back, and the third is setting up a payment that repeats every month.